**Q: I noticed the admin consent link for Claude for Outlook redirects to `pivot.claude.ai`. Doesn't that mean a Microsoft token gets handed to that site when I accept?**

No. The Microsoft Graph admin consent link for Claude for Outlook does name that host as its redirect target:

```
redirect_uri=https://pivot.claude.ai/auth/callback
```

After consent, though, the redirect to `pivot.claude.ai` carries the consent outcome and nothing more. It never includes a token or an authorization code, and you can verify this in a network capture.

The Graph token stays in the user's Outlook client. That holds whether you use the admin consent link or register your own single-tenant application in Microsoft Entra.